"Our platform group says every service now gets a 'spiffy ID' from CyberArk. What am I holding?" asks a new hire on a ski-resort lift-status chatbot that is about to start calling Claude.

The system behind it is Secure Workload Access (SWA), the implementation of SPIFFE inside Secrets Manager from Idira, the company formerly called CyberArk. SWA does two things for the chatbot. It assigns the workload a SPIFFE ID, and it issues a JWT-SVID, short for SPIFFE Verifiable Identity Document. The JWT-SVID is a JSON Web Token (JWT) with a short lifetime, and the SPIFFE ID travels inside it.

That token is what Claude Platform can work with. Through Workload Identity Federation (WIF), the chatbot trades the JWT-SVID for an Anthropic access token, which it uses to call the Claude API.